The `upload` method on `client.files` in the Anthropic Python SDK handles both on-disk and in-memory data. A path uploads a file from disk, and a `(filename, content, content_type)` tuple uploads bytes held in memory.

```python
from pathlib import Path
from anthropic import Anthropic

client = Anthropic()

client.files.upload(file=Path("/path/to/file"))
client.files.upload(file=("file.txt", b"my bytes", "text/plain"))
```

The async client, `AsyncAnthropic`, uses the exact same interface. When it receives a `PathLike` instance, such as the `Path` above, it reads the file's contents asynchronously on its own.